**Q: I just joined the team and honestly have no idea what data we even have in Sisense. Can Claude help me get oriented before I start asking for numbers?**

It can, through the Sisense MCP connector. You can begin by discovering the data sources that your Sisense account is able to access. From there you can pick a model and inspect its structure: which tables it contains, which fields they hold, and how they join to one another. A reasonable first session is to ask Claude which data sources are available to you, then ask it to walk through the tables and joins of the one that you expect to use.